Builders of a supervisor-led multi-agent system have to trade coordination overhead against response quality. Anthropic's guide "Building Effective AI Agents" describes three ways of striking that balance. The supervisor can keep total control of both user interactions and task execution, which is full orchestration. It can concentrate on deciding who gets each task and potentially let specialist agents talk to the user, which is a routing-focused implementation. Or it can step in selectively depending on how complex the task is, which is hybrid coordination.